`ai-readiness`, a private-equity skill in Anthropic's anthropics/financial-services repository, tells Claude to ask two questions up front whenever the portfolio materials don't make the answers obvious. One is how much hold period remains for each company, since the skill holds that AI payback matters less 12 months from exit. The other is whether any portfolio company has already deployed something that worked.